**Taking network access back from an agent**

When a kind of agent should no longer reach a destination, the change takes two edits and one follow-up in the openshell-policy reference from anthropics/claude-quickstarts, which runs Claude Managed Agents sessions in NVIDIA OpenShell sandboxes. First the rule is deleted from the starting policy of the profile (the kind of agent), `policy.yaml`. Then its destination goes on a line of its own, in `host:port` form, in the neighbouring file `revoked.txt`. The two edits are committed like any other change, since both files live in git. The follow-up is to stop the affected sessions, because a sandbox that holds the rule keeps it until it is replaced.